**Viewing a paper from an arXiv `/abs/` link**

A user who shares an arXiv link containing `/abs/` does not have to find the PDF address before Claude can open the paper in a live viewer. That kind of URL is converted to the PDF automatically. The behavior is documented in the `view-pdf` skill, which belongs to the PDF Viewer plugin in anthropics/knowledge-work-plugins on GitHub. There arXiv is one of three kinds of supported source, alongside local files under the client's MCP roots and direct HTTPS PDF URLs.